Lena, a frontend engineer, is drafting the configuration for her company's shared browsing feature and must decide whether sessions get recorded and how long their logs are kept. The co-browsing guide in the partner-built Zoom plugin (anthropics/knowledge-work-plugins) shows example privacy settings for Zoom Cobrowse, which it labels as GDPR/CCPA compliant data handling:

```javascript
// GDPR/CCPA compliant data handling
const privacySettings = {
  piiMask: {
    maskType: "custom_input",
    maskCssSelectors: ".pii-mask"
  },
  sessionRecording: false,  // Don't record sessions
  dataRetention: "24h"      // Auto-delete session logs
};
```

The example combines three measures. The `piiMask` object hides fields carrying the `.pii-mask` class from the agent. Setting `sessionRecording: false` means sessions are not recorded. The value `dataRetention: "24h"` is annotated as auto-deleting session logs. The guide lists these settings under privacy compliance, the first of its security considerations.